**The organization setting that blocks other accounts**

The organization setting that blocks other accounts on a computer reached further in Claude Desktop v4.23118.0 (2026-11-05). Once a member of the organization had signed in on that computer, three more routes became unavailable for as long as the block lasted: the Claude API key, Console sign-in, and the computer's own third-party setup.